The alert-watch routine, routine 2 in Anthropic's oncall-kit, tells Claude to watch the alert channels, correlate across them first, run the triage skill on a new alert and post the diagnosis in that alert's thread. Related alerts get one batched diagnosis, and fixes are proposed, never executed.

```
@Claude watch {{#alerts-channel-1}} and {{#alerts-channel-2}}. When a new
alert lands, run the triage skill from the repo and post the diagnosis in
its thread — correlate across channels first, per the skill. If several
alerts land together or relate to an open incident, triage them as one
batch per the skill: one diagnosis naming every alert it accounts for,
never one post per alert. Propose fixes only — never execute anything.
```